**Q: How does a person end up with a custom role in Claude Enterprise?**

Through a group. In Claude Enterprise, groups are what connect members to custom roles. This is in addition to the one organization role that each member holds, such as primary owner, organization owner, or user.

Note where groups live: they belong to the parent organization and not to the individual Claude Enterprise organization. The parent is the container that normally comes with Claude Enterprise, holds the linked Claude organizations, and is also where single sign-on is set up. When you map out who has which custom role, treat groups as parent-level objects.